**In my MCP server's sampling loop I want to add a short text note next to the tool results, in the same message. Allowed?**

No. The Model Context Protocol proposal SEP-1577 (created 2025-09-30) states that a `SamplingMessage` with tool result content blocks MUST NOT contain other content types. A `SamplingMessage` is one entry in the `messages` array of a `sampling/createMessage` request. Its `content` may be an array of blocks, which makes mixing look possible, but once tool results are in a message, it has to hold tool results only. Your text note counts as another content type, so it can't go there. SEP-1577 is preserved as the design that was accepted, and the current MCP specification is where the authoritative requirement lives.